Users of Callum's operations assistant report that a runbook workflow starts normally and then stops with no message when a big attachment is opened. His code tallies bytes during downloads and quits once the total gets too high.

With SEP-2640, the MCP Skills Extension proposal (created 2026-04-23, status Final), a host like his assistant can decide up front. The per-skill limits are 512 resources and 16 MiB (16,777,216 bytes). When a skill entry's `resources` is an array, it is complete and each item carries `size`, the file's length in bytes. Counting the items and summing `size` checks both limits from the entry alone, before a single file is retrieved. A host that declines a skill on this basis SHOULD tell the user why rather than fail silently on a later read. Hosts MAY also accept larger skills.